**Review notes on a first-draft product launch deck built with Claude Slides**

*Context: the author gave Claude a one-line request, received a deck in Claude Slides (the deck editor that opens beside a conversation with Claude), and plans to send it to the regional team as a PowerPoint file.*

**Content.** The slides could describe any launch, and the three points from our planning meeting are absent. A generic deck means Claude had little to work from. Give it the meeting notes, the launch brief or the earlier conversation, and ask again.

**Brand.** These aren't our colors or fonts. Claude takes those from a design system, so check which one is selected in the message box under + > Design system.

**Images.** Slides 3 and 5 need our logo and the product shots. Don't count on Claude for these, since it may not be able to find or create photos. Attach the files to the conversation, or drop them onto the slides yourself.

**Handoff.** Before downloading as PowerPoint, consider what the regional team can change afterward. They can keep editing text boxes, tables, pictures, slide backgrounds and speaker notes. The pricing chart on slide 7 becomes a picture, as do the icons and shapes, so get it right in Claude first. Slide transitions won't carry over. Slide 9 is marked with Skip slide, which omits a slide from presenting and downloading without deleting it, so it will be missing from their file.